Creating a new workspace and moving traffic into it is how you return to no data retention on Claude Platform after you have keyed a workspace. The old workspace can't be switched back, since its data retention can no longer be turned off. The action that causes this lock is attaching a customer-managed encryption key (CMEK), so decide on retention for a workspace before you attach one.